**Reference: The Tools of the Morning Consult Plugin for Claude**

The Morning Consult plugin, listed in the Claude Marketplace under the description "Global market intelligence: brands, economy & politics," comes with eight tools. A tool here is a named function that the plugin makes available once it has been added to Claude. Every name begins with the prefix `morningconsult_`, and the names can be sorted by the words they share.

| Word in the name | Tools |
|---|---|
| tenant | `morningconsult_active_tenant`, `morningconsult_list_tenants`, `morningconsult_set_active_tenant` |
| search | `morningconsult_search_metrics`, `morningconsult_search_questions` |
| data | `morningconsult_data`, `morningconsult_datasources` |
| query | `morningconsult_query` |

Three names refer to tenants, two begin with search after the prefix, two begin with data, and one is simply query, which accounts for all eight. Two pairs are easy to confuse. `morningconsult_active_tenant` and `morningconsult_set_active_tenant` differ only by the word "set," and `morningconsult_data` is a separate tool from `morningconsult_datasources`.

The plugin that supplies these tools lets a user put questions to Morning Consult's material from within Claude. That material covers syndicated data on brands, audiences, industries, and the economy. It also extends to custom research, meaning research the user has carried out with Morning Consult, which can be queried alongside the syndicated data. A brand team that has run its own study with Morning Consult could therefore ask about that study and about the syndicated brand data through the same plugin.